**Code review: `add_cache_control` for prompt caching on the Claude API**

This Python helper comes from the Claude Cookbook's session memory compaction recipe (January 2026). The recipe updates a summary of the conversation in the background and uses prompt caching to cut the cost of those updates by roughly 80%. Its setup runs `pip install -U anthropic python-dotenv`, calls `load_dotenv()`, creates `client = anthropic.Anthropic()` and sets `MODEL = "claude-sonnet-4-6"`.

```python
from anthropic.types import MessageParam, TextBlockParam

def add_cache_control(messages: list[dict]) -> list[MessageParam]:
    cached_messages: list[MessageParam] = []
    last_user_idx = None

    for i, msg in enumerate(messages):
        if msg["role"] == "user":
            last_user_idx = i

    for i, msg in enumerate(messages):
        content = msg["content"]
        text = content if isinstance(content, str) else content[0]["text"]
        content_block: TextBlockParam = {"type": "text", "text": text}
        if i == last_user_idx:
            content_block["cache_control"] = {"type": "ephemeral"}
        cached_messages.append({"role": msg["role"], "content": [content_block]})

    return cached_messages
```

**First loop.** It overwrites `last_user_idx` at each user turn, so the variable ends up pointing at the final user message.

**Wrapping every message.** A reviewer might suggest converting only the message that gets the cache marker. That suggestion should be declined. Prompt caching works only when the message prefix structure is identical between requests, so all messages, whether they arrive as strings or as lists, leave the function as a content list holding a `{"type": "text", "text": text}` block.

**One marker.** Only the last user message receives `{"type": "ephemeral"}` under `cache_control`. This placement matches the standard API call pattern.

**Input shape.** When content is already a list, the helper reads `content[0]["text"]`, so it keeps the text of the first block only.